Priya administers her agency's Claude organization at claude.ai. The web team has asked for Claude to push fixes to their pull requests next week, and she wants a checklist so that the setup doesn't stall halfway.

The feature they want is PR Steward, which addresses review feedback and attempts to fix failing checks and merge conflicts. On the Claude side, Priya should confirm three things before setup:

* The organization qualifies for PR Steward.
* The organization has usage credits, because those credits pay for PR Steward's work.
* The GitHub connector is turned on at **Organization settings > Connectors** (claude.ai/admin-settings/connectors). With the connector on, people in the organization can connect their GitHub accounts to Claude.

Priya also needs an Owner role or the Claude Ship Admin permission to perform the setup itself.